Noah tests software for an events company. After a teammate changed their assistant, which runs on Claude with Amazon Bedrock, he reran a familiar question: "What is March 12th, 2025 + 50 days? Also, what is March 12th, 2025 + 100 days?" The message log used to show two separate tool calls. Now it shows one, and he suspects that a calculation went missing.

Both calculations are still there. The teammate implemented a batch tool, a developer-defined tool named `batch_tool` that invokes multiple other tools simultaneously. With it in place, the two independent date calculations appear as a single call to `batch_tool`, which contains both as sub-invocations and effectively parallelizes the operations.

To confirm, Noah opens that call's input and reads the `invocations` array. It lists one entry for the 50-day calculation and one for the 100-day calculation, each with a tool `name` and its `arguments` as a JSON string.